**Filling in a deployment config: what's the full list of OpenTelemetry env vars for the Anthropic SDK?**

There are four:

- `ANTHROPIC_OPEN_TELEMETRY=false` turns spans off.
- `ANTHROPIC_OPEN_TELEMETRY_PROPAGATION=false` stops trace context and baggage headers from going out with requests, while spans continue. The C# SDK has no propagation option.
- `ANTHROPIC_OPEN_TELEMETRY_TRACES_CONTENT_MODE=content` puts prompts and responses in spans.
- `ANTHROPIC_OPEN_TELEMETRY_TRACES_MAX_CONTENT_BYTES` changes each span's content limit, which defaults to 0.75 MB.

The conversation ID and the tracer provider have no variable and are set in code. Before you rely on the config, check how the client is constructed. If the code passes `open_telemetry` (the Python name) to it, that option overrides these variables as a whole, nested keys included.